Two people share AWS duties at a vending-machine restocking planner built on Claude Platform on AWS. One writes a job that reads organization activity. The other switches features on in the Claude Console. They drafted one permission list for both and can't tell which entry serves whom.

The Compliance API uses a separate IAM action for each task. Its Activity Feed carries `anthropic_access` events, the Access Transparency records of someone at Anthropic viewing your data.

- Reading the Activity Feed: the job's IAM principal needs `aws-external-anthropic:ListComplianceActivities`.
- Turning the Compliance API on: the administrator's IAM principal needs `aws-external-anthropic:UpdateComplianceSettings` on `Resource: "*"`.

The `AnthropicFullAccess` policy includes `aws-external-anthropic:UpdateComplianceSettings`, so an administrator who has that policy can already use the **Compliance API** toggle on the Console's Compliance page.